A garden-design app is adding a balcony-planner feature, and its developer drafts the steps as "update key policy, then create workspace with key." The app runs on Claude Platform on AWS, and the policy on its customer-managed encryption key (CMEK), an AWS KMS key, lists the specific workspaces allowed to use it.

That order can't work, since there is nothing to put in the policy yet. A workspace gets its compartment ID and its ARN when it is created. The sequence is:

1. Create the workspace without the key.
2. Edit the key policy, adding the workspace to each list it has: the compartment ID in the `StringEquals` entry and the ARN in each `aws:SourceArn` array.
3. Attach the key on the Claude Console's Data retention page, which can't be undone.

The compartment ID appears on that page under **Encryption key** once the workspace is selected.